**Model, token limit and tools for each support request**

Each request from Anthropic's Python insurance chatbot goes to `claude-opus-5-6` with `max_tokens` equal to 2048. The model name is stored as `MODEL = "claude-opus-5-6"` in `config.py`, which also supplies the system prompt `IDENTITY`, the tool list `TOOLS` and the function `get_quote`. The token limit and history are passed in when the chatbot generates a reply:

```python
response_message = self.generate_message(
    messages=self.session_state.messages,
    max_tokens=2048,
)
```

Inside `generate_message`, these values reach the Claude API through `self.anthropic.messages.create(model=MODEL, system=IDENTITY, max_tokens=max_tokens, messages=messages, tools=TOOLS)`.